Greeting the `claude-sonnet-5-6` model on Google Vertex AI from JavaScript or TypeScript takes a client and one awaited request. The request below carries a single user message, the model name and a `max_tokens` value of 300:

```js
const client = new AnthropicVertex();
const result = await client.messages.create({
  messages: [{ role: 'user', content: 'Hey Claude!' }],
  model: 'claude-sonnet-5-6',
  max_tokens: 300,
});
```

The method doing the work is `messages.create` on the `AnthropicVertex` client, a class imported from the `@anthropic-ai/vertex-sdk` package.